**Q: Does it matter when in a conversation thinking gets invalidated? I assumed a break is a break.**

Timing matters a lot. With preserved thinking on Claude API models such as Claude Fable 5.1, a prefix break happens when your harness changes content it already sent, so replayed `thinking` blocks no longer match the conversation that produced them. One edit invalidates every thinking block after the edit point, and a conversation that breaks early loses more blocks than one that breaks late.

Suppose cause A breaks all conversations at turn 2, while cause B breaks one conversation in ten at turn 30. Fix A first: it both reaches more conversations and strikes earlier in each.